**My script fetched the events of a very busy Claude Managed Agents session and got exactly 1000 back. Suspiciously round. Is the history cut off there?**

You most likely got one full page. The polling endpoint, `GET /v1/sessions/{id}/events`, returns a paginated list, and two query parameters control it: `limit`, which defaults to 1000, and `page`. A request that sets neither gets the default `limit`, which explains the round number. Use `page` to move through the rest of the list, or set `limit` yourself. Each request returns immediately, because this is an ordinary paginated GET and not a long-poll. In the Python SDK, the matching call is `client.beta.sessions.events.list()`.